Month-end is slow at a bookkeeping firm whose Claude agent matches invoices to bank entries. Each match is a tool call, a run makes well over a hundred of them, and every request carries all the earlier calls and results again.

Long multi-turn loops like this one, or a long chat, are the case for a message thread, a beta feature of the Claude Messages API. The server keeps the conversation for a short time, so a turn no longer uploads, validates and tokenizes the full history. Requests stay small, and time to first token stays lower and steadier as the run grows.

The agent sends its first request with `"thread": {"type": "create"}`, then only new messages with `"thread": {"type": "continue", "previous_message_id": "<previous response id>"}`. Every request carries the beta header `message-threads-2026-08-12`. Pricing and rate limits stay the same.